The developer of a restaurant-booking concierge plans to paste a refused reply, exactly as received, into the retry so another model can finish it. The reply ends with "Let me check tables " followed by a tool call that never got a result.

Fallback credit, the Messages API beta `fallback-credit-2026-07-01`, allows such a continuation when `stop_details.fallback_has_prefill_claim` is `true`, but the content needs two edits in order. First, remove tool calls that have no result. Second, trim trailing whitespace. In the Python SDK:

```python
def continuation(content):
    blocks = [block for block in content if block.type != "tool_use"]
    if blocks and blocks[-1].type == "text":
        blocks[-1] = blocks[-1].model_copy(update={"text": blocks[-1].text.rstrip()})
    return {"role": "assistant", "content": blocks}
```

Dropping the `tool_use` block makes the text block last, so `rstrip()` then reaches it. The returned message goes at the end of `messages`, and the retry carries the refusal's token in `fallback_credit_token`.